**What's the exact command sequence to reinstall the self-hosted Claude Managed Agents sandbox chart once GKE lists only `v1beta1`?**

After preparing the values file, run these from the top directory of your server's release archive:

```bash
kubectl -n cma delete sandboxtemplates,sandboxwarmpools --all
kubectl -n cma delete secret -l owner=helm,name=cma
helm install cma kubernetes/chart --namespace cma -f cma-values.yaml --wait
kubectl -n cma rollout restart deployment
```

The two deletes clear the objects Helm can't update and Helm's history. The remaining commands install the chart and restart the deployments.

Replace the namespace, Helm release name, values files, and `--set` options with the environment's own. The release name also appears in the label selector `name=cma`, so change it there too. Afterward, update the owner references from `agents.x-k8s.io/v1alpha1` to `agents.x-k8s.io/v1beta1`.